**Claude in Amazon Bedrock from Rust**

Readings from a vineyard's soil sensors pass through a Rust collector on AWS, and the grower would like a plain-language summary every morning. The Rust SDK reaches Claude in Amazon Bedrock (the `bedrock-mantle` endpoint) through the module `anthropic::platforms::bedrock_mantle`. Enable it with `cargo add anthropic --features bedrock`, and add `tokio` with the features `macros,rt-multi-thread`. Build the client from the environment and set the region. `MessageCreateParams::new` takes the model ID, the messages and the maximum token count in that order, and `message.text()` returns the reply. This example calls Claude Opus 5.5, whose access criteria are shown under Amazon Bedrock model access in the AWS console.

```rust
use anthropic::{
    platforms::bedrock_mantle,
    types::messages::{MessageCreateParams, MessageParam},
};

let client = bedrock_mantle::ClientBuilder::from_env()
    .region("us-east-1")
    .build()?;

let question = MessageParam::user("Hello, Claude");
let params = MessageCreateParams::new("anthropic.claude-opus-5-5", [question], 1024);
let message = client.messages().create(params).await?;
println!("{}", message.text());
```